**Q: Does a `/research-synthesis` report just stop at the recommendations? I figured that was the last thing in it.**

No, two more sections come afterward. In the output template of this skill from Anthropic's Design plugin, the recommendations are ranked by priority, and each one carries a reason:

```markdown
### Recommendations
1. **[High priority]** — [Why, based on which findings]
2. **[Medium priority]** — [Why]
3. **[Lower priority]** — [Why]
```

The high-priority item also states which findings it is based on. After that list comes Questions for Further Research, which records what is still unknown. The report closes with Methodology Notes, covering how the research was conducted and any limitations or biases to note.